# Worked Example: Matching a Developer's Complaints to Claude Code Tools

Priya has used Claude Code for a month and writes down six frustrations. Each one falls into an area that has its own key tools.

1. **"I wait for one task to finish before starting the next."** This is a parallel work problem. The tools to learn are `claude --worktree`, `/batch` and `isolation: worktree`.

2. **"Building starts before the approach is settled."** Planning is the area, and its key tools are Shift+Tab, `/effort max` and `claude --name`.

3. **"I explain our conventions over and over."** Memory covers this: `CLAUDE.md`, `/memory`, `/dream`, and `@claude` in pull requests.

4. **"I check every result by hand."** Verification means giving Claude a way to check its own output. The Chrome extension, `/simplify` and the Desktop app are the main tools.

5. **"I retype the same workflows, and something should happen automatically at certain moments."** Automation centers on the `.claude/skills/` and `.claude/agents/` directories and the `--agent` flag. Hooks, which attach to lifecycle events, address the second half; the key events are `PostToolUse`, `Stop`, `PostCompact` and `PermissionRequest`.

6. **"I want better control over what needs my approval."** The permissions tools are `/permissions`, auto mode and `/sandbox`. Sandboxing is off by default, and an organization's policy may disable it.

With time for only one change this week, Priya picks item 4, since the Claude Code team ranks verification as its single most impactful practice. She runs `/help` first to confirm what her session actually includes.